Model migration is available as a goal in `/claude-api hillclimb`, the workflow that repeatedly edits a Claude-powered app and re-scores it on a fixed eval. The option is phrased as moving to another model and recovering the headline metric, meaning the eval's main score, on that model. It sits beside three other goals: raising the headline metric, cutting cost per request and cutting latency. Like those, it is chosen at the start, before the user says which parts of the app may be changed.